Scope determination is the opening step of the SEC compliance checklist in Anthropic's Claude for Financial Advisors plugin, a snapshot of the rules as of July 2026. It asks whether the sender is an SEC-registered RIA (registered investment adviser), a state-registered adviser, a dual registrant (RIA plus broker-dealer) or a broker-dealer only, because the answer decides which rules govern. The Marketing Rule's checks consist of the advertisement test and sections 2–4 of the checklist: general prohibitions, performance advertising, and testimonials, endorsements and third-party ratings. Section 5, on language red flags, applies to every firm type.